A systems administrator is wary. The events team wants Claude connected to their event platform, and he does not want an assistant brought in for one narrow job to be able to change everything. He asks whether permission to edit is all or nothing.

With the RainFocus connector for Claude, it is not. Write actions, the ones that change data rather than read it, are enabled individually, tool by tool, by the organization's RainFocus admin. The connector's marketplace listing gives the purpose: Claude "only gets the write access a given use case actually needs." In practice, the RainFocus admin looks at the job at hand and enables the tools for it. The admin could enable post_room_store, for instance, while leaving post_session_store and post_sessionTime_store off.